A paralegal who joined the legal team after a deal closed is asked to start tracking the post-closing work. He wonders whether he must first prepare a file of basic deal facts, since he cannot find one.

He doesn't have to. When the integration-management skill in Anthropic's claude-for-legal corporate-legal plugin runs with `--init`, it tells Claude to look for the deal's context file here:

```
~/.claude/plugins/config/claude-for-legal/corporate-legal/deals/[code]/deal-context.md
```

`[code]` stands for the deal's code name. If the file exists, Claude reads it. If it is missing, Claude asks for five things: the deal code name, the target company, the close date, the deal lead and outside counsel. Claude then writes the answers into a new `deal-context.md`. The paralegal only needs those five answers ready when he starts.